**Porting notes: moving an agent to Rust on the Claude API**

A team that rewrites an agent in Rust should list the convenience layers it relies on before starting. Anthropic's official Rust SDK, published as the `anthropic` crate, leaves three of them out.

*The tool loop.* A tool runner is a helper that executes the tools Claude asks for and sends the results back. The Rust crate has none, so that cycle becomes a manual loop in your own code.

*Recovery from refusals.* A refusal is a reply in which the model declines the request. The Rust crate includes no middleware that reroutes refused requests to another model. The replacement is the server-side `fallbacks` feature. Not every platform offers it, and where it is missing, your code retries on the fallback model itself.

*MCP servers.* The crate has no helpers for MCP (Model Context Protocol) servers. Two routes remain: use the MCP connector, or declare the server's tools as your own tools.

Budget time for upgrades as well. The SDK is in beta, and its interface can change in a minor release, for example between 0.1 and 0.2. Code ported against one minor version may need edits for the next.

When you are unsure whether a method exists, check the installed crate. Cargo places its source under `~/.cargo/registry/src/`. In that directory, `api.md` lists every method, and `examples/` contains complete programs that you can compare with the code you are porting.